**My students show up every term asking me for the secret phrases that make AI give better answers. Should I just hand out a list and move on?**

A list would answer their request but miss what they need. Claude Academy's Teaching AI Fluency course observes that students often arrive thinking in terms of "prompt tricks", so your class is typical. The course's position is that they have to grow past that view toward a more sophisticated understanding: how to build a genuine collaborative relationship with AI. Its lesson on the Description-Discernment loop, the practice of developing shared context with AI through sustained conversation instead of single prompts, is where instructors find strategies for moving students in that direction.